Keeping Sentry tokens out of the sandbox while scheduled runs still reach Sentry is handled on Anthropic's platform in the Sentry triage Managed Agents quickstart. No token is ever placed in the sandbox where the agent works. Access to `https://mcp.sentry.dev/mcp` comes from a refreshable OAuth credential stored in a vault and injected on the connection to the Sentry MCP server. The credential's type is `mcp_oauth`.